A consultant, Henrik, has two clients with complaints that sound unrelated. A gym chain says its customer chat bot answers a cancellation in the same cheerful way as a class inquiry. A marketing studio says its writing tool produces the same tone for every subject. Both products send all input to the Claude API through one prompt.

Henrik recommends a routing workflow to each. In this pattern an initial Claude call categorizes the request, and the application forwards it to one pipeline with prompts or tools optimized for that category. It is especially valuable for customer service bots, content generation tools, and any application where the right response depends heavily on understanding the type of request being made.

The gym defines categories such as cancellations and class questions. The studio defines genres such as Educational, Comedy and Reviews, each with its own prompt template.